One to two embedded scaffolds per task is the most a differentiated science worksheet may carry. Whether a support counts depends on where it sits. Hint text, organizers and sentence supports printed on each problem or task are counted. A vocabulary box or a claim-evidence-reasoning (CER) frame placed at the top of the worksheet is left out of the count, and so are teacher-side conferring prompts and support stations offered on request. Anthropic's `k12-lesson-differentiation` skill calls this limit the scaffold density cap, part of rule R4 for science.